A search tool that hands back pages of matching documents produces exactly the kind of output worth caching for the Claude API calls that follow. With the SDK tool runner (beta), which automatically runs the tools Claude calls, a developer can modify a result before it goes back to Claude and flag it for prompt caching. The piece of metadata that does this is `cache_control`, set to the ephemeral type. In TypeScript, where `block` is a tool result block from `runner.generateToolResponse()`, the edit is made in place:

```typescript
if (block.type === "tool_result") {
  block.cache_control = { type: "ephemeral" };
}
```